**Q: I've traded for years and care more about whale activity and funding rates than spot prices. Does the CoinMarketCap plugin in the Claude marketplace go that far?**

Both whale tracking and funding rates appear in its listing. CoinMarketCap MCP, the integration behind the plugin, offers on-chain metrics that include address distribution, whale tracking and transaction fees. On the derivatives side, it lets you monitor data such as open interest, funding rates and liquidation volumes. Funding rates therefore fall under derivatives data, while whale tracking is grouped with the on-chain metrics. One of the plugin's listed tools is named `get_global_crypto_derivatives_metrics`.